Priya, a developer who has just finished a notebook of code examples, wants it listed alongside the others in the Claude Cookbooks repository (anthropics/claude-cookbooks) and wonders whether she has to write the listing by hand. The Claude Cookbooks are code and guides for developers building with Claude, and the file `registry.yaml` holds an entry for each listed notebook.

The repository includes a slash command for this job, stored at `.claude/commands/add-registry.md`. A slash command file holds a set of written instructions for Claude. This one is described as "Add a new notebook to registry.yaml", and its opening instruction tells Claude to add a new entry to `registry.yaml` for the notebook specified in the prompt. Priya names her notebook in the prompt, and the command directs Claude to prepare the entry for that notebook.